On his first morning, an intern on a finance analytics team is asked to get Anthropic's example notebooks for generating documents running on his laptop. These are the Skills cookbook in anthropics/claude-cookbooks, and its CLAUDE.md gives the setup steps: create and activate a virtual environment, install the dependencies, and configure an API key.

```bash
python -m venv venv
source venv/bin/activate  # On Windows: venv\Scripts\activate
pip install -r requirements.txt
cp .env.example .env
```

After copying the file, he edits `.env` and adds his `ANTHROPIC_API_KEY`. To open the notebooks he can run `jupyter notebook`, or he can use VSCode with the Jupyter extension. In VSCode he must select the venv kernel, through Cmd+Shift+P → "Python: Select Interpreter", since the wrong interpreter brings the wrong dependencies.